# Code review: an agent file in a Claude Code plugin

A pull request adds this subagent definition to the Claude Code plugin `my-plugin`, at `agents/db-reviewer.md`:

```markdown
---
name: db-reviewer
description: Reviews database migrations.
model: sonnet
isolation: container
initialPrompt: Review the latest migration.
mcpServers:
  db:
    command: node
---

You review migrations and report risky changes.
```

**`isolation: container`.** The field is supported, but `"worktree"` is the only value it accepts. Change it or delete the line.

**`initialPrompt`.** Remove it. Claude Code ignores four fields in a plugin agent's frontmatter: `permissionMode`, `hooks`, `mcpServers`, and `initialPrompt`.

**`mcpServers`.** This block does nothing here, because an agent file can't add an MCP server by itself. An MCP server supplies Claude with tools from an external system, and a plugin declares it in `.mcp.json` at the plugin root, shaped like a project `.mcp.json`:

```json
{
  "mcpServers": {
    "db": {
      "command": "node",
      "args": ["${CLAUDE_PLUGIN_ROOT}/server.js"]
    }
  }
}
```

Dropping the `mcpServers` wrapper and placing `db` at the top level of the file also works.

**The planned `hooks` block.** The author mentioned adding hooks, which are actions that run automatically at lifecycle events, to this same frontmatter. They would be ignored too. Put them in `hooks/hooks.json` at the plugin root under a top-level `"hooks"` key. The shape matches the `hooks` object in `settings.json`, so a hook from settings can be pasted in as it is. The `hooks` manifest key is another place to declare them, and both locations load.

**What can stay.** `name`, `description`, and `model` are fine. The other supported fields are `effort`, `maxTurns`, `autoCompactWindow`, `tools`, `disallowedTools`, `skills`, `memory`, `background`, `omitClaudeMd`, `color`, and `experimental`'s `cacheTtl` key.